**Manual approval mode and web pages in Claude scheduled tasks**

Manual is one of the approval modes for a Claude scheduled task; if your message box shows **Chat** and **Cowork**, it is labeled **Manually approve**. In Manual, a scheduled run can fetch a web page only in three cases: the page's address appears in the task's instructions, it comes from a search, or it comes from an earlier fetch. A changelog entry dated October 27 recorded this limit. Scheduled tasks are offered on Claude's paid plans, which are Pro, Max, Ultra, Team, and Enterprise.